# Modeling the leaf index in an events table

Suppose you load rows from the Compliance API Activity Feed (`GET /v1/compliance/activities`) into a database and want to track the transparency log, the beta append-only record of Access Transparency events. A *leaf* is one event's entry in that log. Four properties of the integer field `transparency_log_leaf_index` shape the schema.

**Make the column nullable.** Just two activity types, `anthropic_access` and `cmek_preserve`, ever have the field, and they have it whenever a leaf exists. Rows of any other type stay empty.

**Read it tolerantly.** An event with no leaf arrives without the key; the feed does not send `null`. A robust verifier maps both forms to one result, which Python's `dict.get` does:

```python
leaf_index = event.get("transparency_log_leaf_index")
has_leaf = leaf_index is not None
```

The `is not None` test matters because zero is a valid position.

**Record the dates that explain empty values.** An Access Transparency event lacks the index for one of two reasons. Either the organization was not enrolled (before enrollment, or in the gap from an un-enrollment to a re-enrollment), or the event predates the creation of the organization's log. Organizations that enrolled before the transparency log was introduced see the second reason across their earlier history. Storing enrollment periods and the log's start lets a query sort these rows.

**Keep verification in a separate column.** The index tells you where to look and proves nothing by itself. Mark a row as committed only after its inclusion proof checks out. When rebuilding leaf bytes, leave the index out: it is assigned at append time and is no part of the leaf.